**Q: Our agent is a port of the commerce-agents reference, not the Python packages. How much more wiring does `/add-commerce-flow` involve for us, and what if a backend system isn't built yet?**

A Python project imports the registry and executor, so wiring a flow there means implementing the backend methods behind the flow's tools. A ported project has two more jobs. It ports the tool contracts from `shopping-agent/core/shopping_agent/tools/registry.py` or `merchant-agent/core/merchant_agent/tools/registry.py`, depending on the role, and it ports the handlers from that role's `executor.py`.

A missing system does not block you. Under the commerce-builder plugin's command, a method whose system is missing becomes a typed stub, following the wiring table in `/scaffold-commerce-agent`, so the flow runs against stubs first.